An IT administrator at a furniture retailer keeps a spreadsheet of three internal tools. One runs on Claude Haiku 5.5, another on Claude Sonnet 5.5 and the third on Claude Opus 5.5. To learn how current each one is, he has been quizzing them about recent headlines and guessing a date from the replies.

He can drop the quiz, because Anthropic publishes a knowledge cutoff for each Claude model. This is the date up to which the model's training data extends. Claude Haiku 5.5, Claude Sonnet 5.5 and Claude Opus 5.5 were each trained on data up until June 2026, so all three rows get the same entry. The spreadsheet should also carry the caveat for staff: these three models may not be aware of events or information from after June 2026, and answers about more recent events may not be accurate.